An IT administrator named Gareth gets a handful of tickets each month from engineers who say that Claude Desktop makes them log in again. One ticket asks whether the company's single sign-on (SSO) is broken. Each includes the same card from the Code tab:

```text
Sign in again to continue
```

The Claude Desktop app shows this card when a local, WSL, or SSH session in the Code tab needs a new saved sign-in and the user hasn't signed in recently. For those sessions, a prompt up to about once a month for each account and organization on each computer is routine, with or without SSO.

Gareth tells the engineers to click **Sign in again** and sign in. A repeat within three weeks, with the same account and organization on the same computer, is the case to follow up: he checks for a Claude Desktop version older than v5.11492.0.